Claude Console is where developers begin adding support for Sign in with Claude. A developer creates an app in Claude Console and then follows the steps in the docs. Anthropic gave these instructions on December 16, 2026, when it announced the beta that lets users sign up for or sign in to supported plugins with their Claude account.